For someone building hardware that connects to Claude Cowork and Claude Code, the part described as stable is the BLE (Bluetooth Low Energy) protocol, while Anthropic's example desk pet firmware counts as only one implementation of it. That distinction is drawn in the CONTRIBUTING.md of the GitHub repository anthropics/claude-desktop-buddy, which puts it this way: "`REFERENCE.md` is the contract, this firmware is just one way to honor it."